Lena develops a mobile game on an aging laptop that already struggles with her editor and emulator open. She wants a heavy review of a big branch but doesn't want it tying up her machine or her terminal.

Where the review runs is a main difference between Claude Code's two review commands. `/code-review` runs locally, inside her session. `/code-review ultra` starts ultrareview, a research preview feature that runs in a cloud sandbox on Anthropic's infrastructure, so it uses no local resources and her terminal stays free.

```text
/code-review ultra
```

Because it is a cloud session, ultrareview requires a claude.ai account. It isn't available on Amazon Bedrock, Google Cloud's Agent Platform, or Microsoft Foundry, where this command runs a local review instead. The same happens on Team and Enterprise plans with versions earlier than Claude Code v2.1.321.